**Q: In the Claude Agent SDK email agent demo, should my action build the chart or table itself, or does something else draw it?**

Something else draws it. For the email agent in the anthropics/claude-agent-sdk-demos repository, the UI State and Components Specification proposes keeping state management independent of presentation. Actions and listeners manipulate the data, called UI state, which is persistent, structured data such as expenses, packages or tasks. Components, which are React components in the chat interface, read that state and render it.

In the proposed TypeScript types, `ActionContext` and `ListenerContext` both gain the same data interface:

```typescript
uiState: {
  get<T>(stateId: string): Promise<T | null>;
  set<T>(stateId: string, data: T): Promise<void>;
};
```

Your action writes with `set`, and a component receives the data through its `state` prop.